**One call for all project usage, old and new?**

*I'm building a daily dashboard on the Claude Enterprise Analytics API. Our org has classic projects and the newer kind. Can a single endpoint feed it?*

Plan on two sources. On November 30, 2026, the Claude Enterprise Analytics API started reporting daily usage of the new projects experience, which was in beta for Claude Enterprise organizations, at its own path:

```
GET /v1/organizations/analytics/projects
```

The classic project usage endpoint reported classic projects only. A dashboard that reads just the classic endpoint therefore shows nothing for new-experience projects. Call the path above for those, and keep the classic endpoint for your classic projects.